Logs from a sailing club's race-report generator are full of identical status checks. Its Rust code submits a season's worth of report prompts to Claude in one go and then asks whether they are done in a loop with no pause at all.

A job sent through the Message Batches API on Claude Platform can take up to 24 hours, so spacing the checks out makes sense. With the Anthropic Rust SDK, the loop can sleep for 60 seconds before each `retrieve` call and so check once a minute. The sleep comes from tokio's `time` feature, which has to be added first:

```sh
cargo add tokio --features time
```

```rust
while batch.processing_status != MessageBatchProcessingStatus::Ended {
    tokio::time::sleep(std::time::Duration::from_secs(60)).await;
    batch = batches.retrieve(&batch.id).await?;
}
```

Here `batches` is `client.messages().batches()`, and `batch` is the mutable value returned by `batches.create(requests).await?`.